**Stopping slightly wrong colors from creeping in**

A product designer compares a new page with the brand's theme. The blue is a shade off, the corners are rounded differently, and the gaps between cards are numbers someone typed by hand. The page was built with Claude's help, and he asks how Claude could use the real values.

Tseha, listed in the Claude marketplace, provides design tokens, which are the values that make up an organization's theme. The tokens it supplies cover five areas: colors, typography, spacing, radius and shadows. The stated purpose is that styling uses the organization's real theme values instead of hardcoded ones.

His off-shade blue, corner rounding and card gaps fall under colors, radius and spacing. According to Tseha's listing, after a user connects it and signs in, Claude automatically pulls tokens when helping with design or front-end work. One of Tseha's tools is named `get_style_tokens`.